**Practice exercise: predict the outcome of four session requests**

An agent in Claude Managed Agents has a system prompt, one skill, one MCP server, and a `tools` list that includes an `mcp_toolset` entry referencing that server. Each request below uses `agent_with_overrides`, the form of the `agent` parameter that changes configuration for one session, and is passed to the Python SDK's `client.beta.sessions.create` together with `environment_id=environment_id`.

```python
# A
agent={"type": "agent_with_overrides", "id": agent.id,
       "model": "claude-opus-5-6", "system": None}
# B
agent={"type": "agent_with_overrides", "id": agent.id, "tools": []}
# C
agent={"type": "agent_with_overrides", "id": agent.id, "mcp_servers": []}
# D
agent={"type": "agent_with_overrides", "id": agent.id,
       "tools": tools_without_mcp, "mcp_servers": []}
```

In D, `tools_without_mcp` is the agent's tool list with the `mcp_toolset` entry removed.

**A** is the standard way to swap the model and clear the system prompt. The session runs on `claude-opus-5-6` with no system prompt, and it inherits tools, MCP servers and skills.

**B** returns a 400 error. The skill is inherited, so the session's effective `skills` is non-empty, and skills require the `read` tool. Tools cannot be cleared under that condition.

**C** also returns a 400 error. The inherited `tools` list still contains the `mcp_toolset` that points at the agent's server, and this blocks the clearing of `mcp_servers`.

**D** is the corrected version of C: it overrides `tools` in the same request to drop the `mcp_toolset` entry and clears `mcp_servers`. One caution applies. A `tools` override never merges with the agent's list, so `tools_without_mcp` has to name every tool that the session keeps. A tool left out of that list is missing from the session.